When no explicit membership exists, every service account has an implicit membership in the default workspace. Its role is `workspace_user`, and removing it is not possible. The Anthropic Terraform provider, currently in public beta, flags a membership of this kind with a read-only Boolean set to true: the `implicit` attribute of `anthropic_workspace_service_account`.